Something readable should reach the user even when the Claude API declines a request without saying why. In Python, `details.explanation if details else None` avoids an error when `stop_details` is absent, and `explanation or "This request was declined."` covers a null explanation. Answered requests take the other path and have their text blocks printed. Given `response` from `client.messages.create(...)`, all of this hangs on the `stop_reason == "refusal"` test:

```python
if response.stop_reason == "refusal":
    details = response.stop_details
    explanation = details.explanation if details else None
    print(explanation or "This request was declined.")
else:
    for block in response.content:
        if block.type == "text":
            print(block.text)
```